**Q: If Claude writes custom code for my Softr app and a later revision breaks the page, I can get the earlier one back, correct?**

Correct. The Softr connector, which gives Claude access to your Softr workspace, lets you extend any page of a Softr app with a custom code block that Claude writes for you. Every version of that block is saved, and the purpose of saving them is that you can roll back. If you ask Claude for a change and prefer what you had before, the earlier version is still there to return to. This applies to any page in the app.